# BCG's Timeline for Enterprise AI Agents

Boston Consulting Group (BCG) described how it expected agent adoption to unfold in Anthropic's 2026 State of AI Agents report. The forward-looking stages below are BCG's predictions.

**Early successes.** BCG said the first wins came from constrained agents, meaning systems designed for specific, bounded tasks.

**2025.** BCG referred to this as the "year of agents".

**2026.** BCG called this the year enterprises start to put agents to work, and forecast a shift to agents driving measurable impact on business results beyond coding. Autonomous agents promise more scalability and flexibility than constrained ones. They have the capacity to change how companies operate, on the condition that they are built well.

**As infrastructure develops.** More agent-ready infrastructure will emerge, BCG predicted, giving remote Model Context Protocol (MCP) servers as an example. This would make broader ecosystems accessible to agents.

**Agent-to-agent workflows, in order.** BCG expected the first reliable agent-to-agent workflows to show up in consumer contexts, with enterprise deployment coming afterward.

**What the added connectivity demands.** Companies will have to streamline and integrate their data, design their own agent ecosystems, and implement change programs that span people, technology and AI.

BCG also reported what speeds this progression among its own clients. They realize profit-and-loss (P&L) impact faster when they put agents at the center of an end-to-end transformation of their systems, rather than attaching agents to legacy processes as a tack-on. It added that AI transformation has to serve a business strategy, treating the business challenges to be solved as a North Star.